**Heard there's an application that lets you skip 30-day retention on newer Claude models. What does it actually grant?**

That's the data retention exemption. Covered Models such as Claude Opus 5.6 and the Claude Fable and Claude Mythos 5, 5.1 and 5.2 models normally require 30-day retention. The exemption lets an organization use supported Covered Models under legacy zero data retention (Legacy ZDR) instead.

Three conditions shape it. The applicant is an organization that already has Legacy ZDR. The permitted usage is internal use. And it applies to *supported* Covered Models, so don't assume every model on the list is included.

The application covers the Claude API, Claude Platform on AWS, and Claude Models on Google Cloud (Anthropic managed).